**Old ticket data riding along on new API calls**

By the time a Claude support agent reaches ticket five of a queue, each API call is also sending everything gathered for tickets one through four, provided no compaction (summarizing of history) has taken place. A closed ticket's classification and drafted reply sit in context even though the agent has moved on. The Claude Cookbook's compaction tutorial of November 24, 2025, which uses the Anthropic Python SDK, gives these two effects separate names: the growing bill is called compounding costs, and the lingering results of finished work are called context pollution.